"Do I have to get tenant approval for this, or can I move on?" asks a systems administrator at a hotel group who is halfway through connecting Claude in Excel to the group's own cloud.

In the `claude-for-msft-365-install` setup wizard, Azure admin consent is Step 2, and it is only required when the configuration sets `entra_sso=1`, which has the Claude Office add-in acquire the user's Entra ID token. AWS Bedrock is one such case, because the Entra token serves as the STS web identity used to assume the AWS role. Per-user config is another, whether it comes through extension attributes or through a bootstrap endpoint. Keyless Azure AI Foundry sign-in also sets `entra_sso=1` and always needs consent.

When consent is required, the wizard has Claude read `${CLAUDE_PLUGIN_ROOT}/commands/consent.md` and follow it. Otherwise the administrator skips ahead to Step 3.